Two colleagues at an events agency are building a virtual stage in Unreal with Zoom meetings inside it. The programmer writes C++, while the designer works in Blueprint. The programmer mentions a call he uses, and the designer cannot find it on her side.

The Unreal Lifecycle Workflow document in the Zoom plugin (`partner-built/zoom-plugin` in Anthropic's `knowledge-work-plugins` repository) warns about this kind of gap. Under the heading "Wrapper-Specific Risk" it states: "Method availability differs between C++ wrapper and Blueprint wrapper." The Zoom Meeting SDK for Unreal is reached through these two wrappers, and the set of methods they offer is not the same.

The practical consequence for the pair is that finding a method in one wrapper does not show that the other wrapper has it. They should confirm each method in the wrapper where it will actually be called before dividing the work between C++ and Blueprint.